**`external_keys.create` and `external_keys.validate` as Console buttons**

`external_keys.create` does through the Admin API what **Add key** does in the Claude Console, and `external_keys.validate` does what **Verify** does. Both operations concern a customer-managed encryption key (CMEK) on Claude Platform: the first adds the key as an external key, and the second checks it. In the Python SDK they are reached through `client.organization`.

```python
# Console: Add key
external_key = client.organization.external_keys.create(
    display_name="<friendly-name>",
    geo="us",
    provider_config={"type": "aws", "kms_arn": "<key-arn>"},
)

# Console: Verify
validation = client.organization.external_keys.validate(external_key.id)
```